**Q: I'm new to sales and a teammate told me there's a way to work with Salesforce from inside Claude, including prepping for calls. Is that right?**

Yes, your teammate is right. Anthropic announced a new plugin called Salesforce in Claude in an article dated Dec 15, 2026, titled "Bringing Salesforce into Claude". Call preparation is one of four tasks that Anthropic listed for sellers using the plugin:

- researching companies
- prepping for calls
- reviewing pipeline
- drafting CRM updates

CRM stands for customer relationship management. For that last task, Anthropic's wording is that sellers can "draft CRM updates" with the Salesforce in Claude plugin.